Hiroshi, a strategy manager at a manufacturer, gets twenty minutes with senior leadership every three months to report on the company's AI trial. His draft is forty charts with no conclusion and no word from the people using the tool.

According to Anthropic's Enterprise AI Transformation Guide, quarterly executive briefings on an AI pilot should synthesize findings into strategic recommendations. They should also include qualitative feedback alongside quantitative metrics, with user testimonials and specific use cases given as material to bring in. These briefings are one of three parts of the review cadence the guide suggests considering; the others are regular stakeholder reviews with weekly dashboards and monthly business reviews. Hiroshi's revision would lead with recommendations, support them with numbers, and add testimonials and concrete use cases.